A manufacturer installed self-hosted Claude Managed Agents long ago for an agent that summarizes equipment logs, and nobody has updated it since. A new engineer checks the name of the archive it was installed from, which carries the release number, and finds a release earlier than 0.13.0.

The engineer doesn't need to install the releases in between to reach 0.20.0. A release this old does add one requirement: for anything earlier than 0.13.0, also follow `CHANGELOG.md` in the 0.13.0 archive.

That changelog supplements the changes for later releases and does not replace them. The engineer still makes the changes that apply to 0.14.0 or earlier, such as setting `CMA_STORE__CREDENTIALS_ENCRYPTION_KEY`, and those that apply to 0.15.0 or earlier, such as updating tooling from `cma-onprem` to `cma-server`.